**`execution_identity` on `anthropic_beta_agent`**

`execution_identity` is an optional argument of the `anthropic_beta_agent` resource in the Anthropic Terraform provider. It sets the execution principal, the identity under which runs of the Claude Managed Agents agent execute. Three inputs produce the same result and store the default: omitting the argument, sending null, or sending `{"type": "service_account"}`. Its nested options are `service_account` and `aws_role`.